A knowledge manager watches her company's shared collection of AI automations grow into the hundreds, with near-copies and bloated instructions creeping in. Reviewing each one by hand is no longer realistic.

Brainlabs met the same problem with its Claude Cowork skills library and answered it with a Claude-powered "skills auditor," which is itself a skill. According to Anthropic's case study, the auditor reviews every other skill for duplication, overlapping instructions and token inefficiency, then proposes consolidations and rewrites. CTO Ben Vincent described its question as "have you done this in a clean way, is it concise?" He explained the timing too: "We built it after versions 2, 3, and 4 of the library got unwieldy from over-enthusiastic agent creation across the company." The auditor was the media agency's way to keep quality high as the library grew.